**How to turn on smart reports in a Claude Enterprise organization**

Smart reports analyze how a team uses Claude, what the work costs, and where sessions run into friction. They are available on Claude Enterprise plans. Organizations that use customer-managed encryption keys (CMEK), a HIPAA configuration, or a hybrid deployment that runs inference on their own cloud provider can't use them.

**Who can do this:** only a Primary Owner or Owner. An Admin, or someone in a custom role with Analytics view access, can create and view reports once the feature is on, but can't enable it.

1. Go to **Organization settings > Capabilities**.
2. Find the **Analytics** section.
3. Turn on the "Smart reports" toggle. It is off by default. Turning it on makes smart reports available to your organization's admins with analytics access.
4. Optionally, turn on "Allow attribution to individual users," which is also off by default.

**What step 4 changes.** A drilldown is the view that opens the individual sessions behind a chart. The attribution toggle decides whether report viewers can ever see who ran one of those sessions.

| Toggle | What a drilldown shows |
|---|---|
| Off | "User" in place of every name, with session IDs hidden |
| On | "User" by default, plus an in-report control that reveals member names and session IDs |

Switching the toggle on does not expose names automatically. The viewer has to use the control, and each time a viewer reveals names, the action is logged.

After these steps, Primary Owners, Owners, Admins, and custom roles with Analytics view access can create and view reports. Even with names revealed, reports should not be used to evaluate individual performance or make employment decisions.